**Q: I've updated our SSH host allowlist for Claude Desktop and triple-checked the hostnames, yet one laptop behaves as if it's reading some other list. Where should I look?**

The laptop may be getting `sshHostAllowlist`, the setting that lists the hosts SSH remote sessions may reach, from somewhere other than the place you edited. Check two things:

1. Which configuration source supplies the allowlist on that device.
2. Whether the device moved to an admin console organization.

The error card helps too. The details on "Your organization doesn't allow this SSH connection" say whether the list that the device is using is unset, empty, or missing an entry for the host or one of its jump hosts.